Half of a dental-scheduling product's .NET dependencies accept a chat client through one common Microsoft interface, and the lead developer is about to write an adapter class so that Claude can be plugged in as well. That adapter already ships in the Anthropic C# SDK, which implements `IChatClient`, the interface from the `Microsoft.Extensions.AI.Abstractions` library. Libraries that integrate with those core abstractions can therefore work with Claude through it.

Calling `AsIChatClient` on an `AnthropicClient` and passing a model ID produces the object to hand over:

```csharp
using Anthropic;
using Microsoft.Extensions.AI;

AnthropicClient client = new();

IChatClient chatClient = client.AsIChatClient("claude-opus-5-6");
```

The string `"claude-opus-5-6"` names the model that the chat client uses. The integration covers more than `AnthropicClient`: `Anthropic.Services.IBetaService` can be used with those libraries in the same way.